`scope` lists, separated by spaces, what your app requests in Sign in with Claude (Claude Platform, beta). The value `openid email` covers the user's identity and email address, and the approval page, where the user grants the request, displays **Confirm your identity** and **Share your email address**. Adding `profile` gets the user's name too. For these scopes the approval page doesn't ask for an organization. In the Python example, the entry passed into the authorization URL's query string is:

```python
"scope": "openid email",
```